**Why one tool keeps prompting in `bypassPermissions` mode**

Marco runs Claude Code in `bypassPermissions` mode while refactoring a game's build scripts. One tool from a connected Model Context Protocol (MCP) server still stops and asks him each time. He added an allow rule for it, and nothing changed.

The server's author marked that tool with `_meta["anthropic/requiresUserInteraction"]` set to `true` in its `tools/list` entry. For such a tool, Claude Code shows the permission prompt on every call that Claude makes, including in the `acceptEdits`, `auto`, and `bypassPermissions` permission modes. The prompt has no "don't ask again" option, and allow rules that match the tool don't skip it.

Marco therefore answers the prompt each time. Switching to `dontAsk` mode wouldn't get the call through: there, and in a `-p` run with nothing to answer the prompt, Claude Code denies the call.